A landscaping company's only developer has a weekend to learn how Claude can schedule crew visits on its own. The plan is to start tiny, understand each moving part, and finish with something fit for production.

The Claude Platform tutorial "Build a tool-using agent" follows that path with a calendar-management agent built in five rings. Each ring is a complete, runnable program that adds exactly one concept to the previous one, and any ring can be copied into a fresh file and run without earlier code. Ring 1 is one tool in a single turn: the Python example gives `claude-opus-5-6` a `create_calendar_event` tool, receives one call and returns one result. Later the developer writes the agentic loop by hand, meaning code that keeps running tools and feeding results back to Claude. By the end, the SDK's tool runner abstraction has replaced that hand-written loop.